**When a Zoom Contact Center session finishes in my iOS app, what cleanup am I supposed to do?**

The Contact Center iOS preflight runbook in the partner-built Zoom plugin, found in anthropics/knowledge-work-plugins, names two tasks. End the channel session and release the service resources cleanly, and make sure your iOS integration forwards app lifecycle callbacks. Both belong to the runbook's fifth check, which covers cleanup and upgrade posture. The callback item comes up again in the runbook's decision tree, where lifecycle callbacks are one of the suspects when a rejoin or resume fails.